**Heavily downscaled screenshots and model choice**

Large displays force screenshots to be shrunk considerably before they reach Claude, and models differ in how well they cope. Within the group that uses the beta `computer_20251124` computer use tool, the model that tolerates heavy downscaling better than Claude Opus 4.6, and also beats it on mechanical click precision, is Claude Sonnet 4.6. Another route is to shrink images less. A higher resolution limit makes that possible on Claude Opus 4.7, whose click precision is roughly comparable to that of Sonnet 4.6.